**What the effort parameter does not control on Claude Opus 5**

Effort, a parameter of the Claude API, sets how much Claude Opus 5 thinks. It does not set how much the model says to the user. Moving to a lower level can reduce the volume of thinking, yet the visible response may come back no shorter than before. For that reason effort is an unreliable tool for trimming answers on Claude Opus 5, and a developer who wants less text should state that requirement in the prompt.